A tool on a Model Context Protocol (MCP) server can return far more text than a short preview holds. When that happens in a Claude Managed Agents session (the product is in beta), the complete result stays available: anything over 100,000 characters, roughly 25,000 tokens, is saved as a sandbox file with no action from the developer. What reaches the model is a shortened preview plus the file path for reading the rest. This behavior is the MCP connector's tool output handling.